A team lead wants the results of a model-name review to appear where the author of the change will see them, in a form the author can act on. The `model-check` command of anthropics/claude-cookbooks closes with two instructions that cover this. The first is "Provide clear, actionable feedback on any issues found." The second, marked as important, tells Claude to post its findings as a comment on the pull request with this GitHub CLI command:

```
gh pr comment $PR_NUMBER --body "your findings"
```

`$PR_NUMBER` stands for the number of the pull request, and the text after `--body` is replaced by what Claude found, such as superseded models, must-fix references or non-public names. The command file permits the call, since its `allowed-tools` line includes `Bash(gh pr comment:*)`.